Before pointing existing Messages API code at `claude-opus-5-6`, look at the last entry of the conversation and at the sampling settings. Claude Opus 5.6 can respond with a 400 error when the final item in `messages` is a prefilled assistant turn, a technique called prefill. It can do the same when the request carries sampling parameters. Remove the prefilled turn, and delete all three parameters: `top_k`, `top_p` and `temperature`.